**Can my app show users how Claude got to its answer while the response is still coming in?**

*I'm building a tutoring chat on the Claude API. Students get a final answer but no sense of the steps behind it. Can I display some of the reasoning live?*

Yes, by streaming thinking summaries. Thinking is the reasoning Claude does before it answers, and the Claude API can send a summary of it over a streamed response. Your app displays the summary as it arrives and the answer after it, so students see how Claude reached its result. The request turns this on with `thinking={"type": "adaptive", "display": "summarized"}` (Python SDK syntax), and your streaming loop renders `thinking_delta` events separately from `text_delta` events.